plan.md is the approved implementation plan that an engineer commits after a Claude Code plan mode session, as described in Anthropic's "The AI-native SDLC playbook." Once committed, it joins the audit trail, and the PR review play in Stage 5 (Deploy) checks the eventual diff against it. The playbook says that with a solid plan, implementation is often a single pass. When implementation departs from the plan, plan.md should be updated in the same commit, and teams can consider a hook to enforce synchronization between the two.